Seven memory tools can be named in Claude Managed Agents on Amazon Bedrock, and each has a fixed string identifier. The seven strings are `"memory_list"`, `"memory_read"`, `"memory_search"`, `"memory_write"`, `"memory_str_replace"`, `"memory_append"` and `"memory_delete"`. A developer who configures one memory tool picks one of these strings to say which tool is meant. The API reference calls the type that holds this set of values `BetaManagedAgentsMemoryToolName`.